**When my Claude Managed Agents agent runs a shell command or edits a file, where does that happen? Is Claude running inside that box too?**

The command runs in a Container, and Claude's loop does not. In Claude Managed Agents, a Container is an isolated compute instance that serves as the workspace for tool execution: bash, file operations and code all run there. The agent loop, meaning Claude plus the tool calls it makes, runs on Anthropic's orchestration layer. From that layer the loop acts on the container through tool calls. So if the agent runs your test suite, the orchestration layer issues the tool call and the container is where bash executes it. Containers are provisioned from an environment, which is a configuration template.